**What counts as activity for a project's retention period?**

*Our org on Claude Enterprise has a retention period for projects. I've got a project I set up ages ago but still add documents to now and then. Is it about to disappear because it's old?*

The creation date isn't what matters. Under Claude Enterprise custom data retention, a project's retention period starts from the time the project was last updated. Updates include creating a chat in the project and modifying the project knowledge base. So if you changed the knowledge base last week, the period counts from last week. Should the project go the full period without an update, it is permanently deleted, together with the chats and artifacts inside it.